**Allowed network hosts in Claude for Government**

**Allowed network hosts** is the Config page setting where Claude for Government administrators manage the egress allowlist for Claude Desktop. An egress allowlist names the outbound destinations that certain tools may reach. Each entry takes one of three forms: an exact hostname, a wildcard pattern such as `*.example.com`, or a lone `*`, which allows all outbound traffic.